An organization that blocked the Sentry hosts to stop Claude Desktop's crash and error reports lost that effect with v18.19841.1, released on 2026-12-01, because that version began sending the reports to claude.ai. The change was marked as breaking for third-party (3P) deployments. Organizations that want the reports should allow `claude.ai`, and the Sentry hosts can go after all devices have the update. Those that want no reports set `disableEssentialTelemetry` to `true`.